# How to Write a Builder Brief with Claude

A builder brief is a context document that you write once and give to AI at the start of any project. It works as onboarding for your AI collaborator. The exercise comes from Claude Academy's course "AI Fluency for builders", where learners refer back to their brief in exercises throughout the course.

**Step 1: Reflect in writing, with no AI tool open.** Record what you are building or planning to build, naming the product, its users and the problem it solves. State your role and what you are personally responsible for shipping. Note where you already use AI, where you have avoided it, and why. Finish by filling in this sentence: "If AI could handle ___, I could spend more time on ___, which is where the most important decisions get made."

**Step 2: Open Claude or any other AI assistant.** Say that you are a builder and that you want to create a reusable context document for future AI collaboration.

**Step 3: Share your written answers and ask for a draft.** Specify that you want a brief you can paste into future sessions.

**Step 4: Check the coverage.** The brief should address four areas:

- what you are building and who it is for
- your role and what you own
- your constraints, including team size, stack, timelines and non-negotiables
- where you want AI involved and where you don't

**Step 5: Review the draft together with the assistant.** Add anything that is missing.

**Step 6: Request a format that is easy to copy and reuse.** The result is your builder brief for the course.